An administrator may prefer that a flagged agent do nothing further until its fix is in place. Claude Managed Agents supports this from the same page that shows the agent's risk detection findings, where one click and a confirmation stop the agent. Before confirming, keep in mind that every one of the agent's sessions loses its sandbox and that resuming won't recover any of them. The button to look for is **Pause agent**.